A tech lead is about to send a batch of AI agents to translate a C library into Rust. She has planned restrictions on what they may do, and she wonders whether anything confirms those restrictions are actually in force before the work spreads out.

Anthropic's Claude Code Migration Kit learned this the hard way. Its RUN-NOTES.md, in the GitHub repository anthropics/code-migration-kit-with-claude-code, records that Run 2, the C → Rust port of the tinyexpr expression parser on 2026-06-11, produced 13 findings about the kit itself, all since fixed. In one of them, `.claude/settings.json` was never installed and nothing checked for it, so the guardrails were silently absent for the whole run.

The kit's prompts 03 and 04 now verify that the file is present. If it is missing, they refuse to fan out work to parallel agents.